Cost per completed task is the metric to track when optimizing Claude API spend. Per-token price can mislead, since a cheaper model that takes more turns or retries may cost more end to end. Roll usage up per task, run each configuration more than once, and read cost together with pass rate. Decide the required pass rate from baseline eval runs beforehand, hold it as the constraint, and minimize cost beneath it.